`ContentShape`, the PHPStan type for message content in the Claude API PHP SDK, is named `MessageContentParamShape` in the SDK for API version `2026-10-21`. The rename follows the classes that the PHPStan types describe. `MessageParam\Content` has become `MessageContentParam`, and the beta class `BetaMessageParam\Content` has become `BetaMessageContentParam`. References to the old class names and to the old shape name both need updating.